**Q: If my prompt says "extract only what the note says", that's enough to keep a model's own medical knowledge out of the results, isn't it?**

Not according to Anthropic's clinical-note-extract skill. Its `failure-modes.md` catalog, in the anthropics/healthcare repository, lists parametric-knowledge leakage as failure mode 4: a model given that very instruction still applies its own clinical knowledge. The catalog names three forms. The model corrects a wrong drug indication, fills in a normal range, or infers a diagnosis from findings. In each case the output holds something the note did not say. The skill prevents this with Rule 3, summarized as "extract, don't know", one of the rules in `rules.md` that its extraction workers follow.